A technical support agent is helping a customer whose connection to a partner's tool broke after the partner shipped an update. The explanation probably sits outside her own company's documents.

The customer-research skill in Anthropic's customer-support plugin has Claude search five tiers of sources, and Tier 4 is external sources. It has three parts. Web search covers official documentation, blog posts and community forums. Public material covers knowledge bases, help centers and release notes. Third-party documentation covers integration partners and complementary tools. The partner's release notes and docs fall within this tier, as would a forum thread from another user with the same failure. The skill rates Tier 4 confidence as Low-Medium, noting that such material "May not reflect your specific situation".